Three endings are worth telling apart when streaming Claude through `client.beta.messages.toolRunner` in TypeScript (beta). If a text-only reply runs out of tokens, the shortened text simply comes back as the final message. If Claude refuses, the loop has to end, since a refusal can cut a tool call off mid-input. If the output failed schema enforcement, the loop ends too. The last two cases appear as the `stop_reason` values `refusal` and `schema_enforcement_failed`.

```typescript
// inside: for await (const messageStream of runner)
const message = await messageStream.finalMessage();
const reason = message.stop_reason as string;
if (reason === "refusal" || reason === "schema_enforcement_failed") break;
```